**Reading an archived service account's details in the Claude API**

Three pairs of fields match a timestamp with an actor ID: `created_at` with `created_by_actor_id`, `updated_at` with `updated_by_actor_id`, and `archived_at` with `archived_by_actor_id`. Five more fields describe the identity: `id` (such as `svac_01SDCCSbTxrXDpWc1phhtcfK`), `name` (such as `ci-deploy-bot`), `description`, `organization_role` (such as `admin`) and `type`, whose value is `service_account`. Together they form the `ServiceAccount` object in the example response of the Claude API's Archive Service Account endpoint.